Daily aggregates of Claude Code productivity, tool usage and cost can feed an internal report when a script is able to request them. Organizations gained that programmatic route on September 10, 2025. The interface that Anthropic launched for it on the Claude Platform was named the Claude Code Analytics API, and the usage metrics it exposed were rolled up per day.